**Avoiding a "please re-enable your plugins" email**

Sofia administers Claude Desktop on third-party (3P) for an engineering company and is preparing a new configuration. Employees have switched on optional company plugins, some from an internal directory and some from a git repository. She has drafted an email asking everyone to switch them on again.

The automatic copy of earlier third-party sessions may make it unnecessary. When it is on, the organization's optional plugins that a user had turned on are turned on again, if they come from the organization's plugins directory or from a marketplace hosted at the address of its gateway or bootstrap server.

Other marketplaces, such as her git repository, need two things. Users must run Claude Desktop 2.42304.0 or later, and Sofia must offer the marketplace from the same repository or URL as before.